**Where to report a problem with Claude Code self-hosted environments**

An operator running Claude Code cloud sessions on runners in the company's own network may meet a problem that needs Anthropic's attention. That setup is called a self-hosted environment, and it is offered as a public beta to Team and Enterprise plans. The route for reporting an issue with it is to contact your Anthropic account team.